**Changing a single cell of a Jupyter notebook with Claude Code**

When a task calls for altering a Jupyter notebook, Claude Code makes the change cell by cell, using the `cell_id` of each cell to pick the target. If the notebook is stored in certain encodings other than UTF-8, Windows-1252 for instance, the edit is refused. The built-in tool responsible for both behaviors is named NotebookEdit.